You may prefer that Claude Code not run at all rather than run Claude's shell commands without the Bash sandbox. By default it does the latter when the sandbox's startup check fails, for example because bubblewrap is missing. To require a working sandbox and have Claude Code refuse to start in that situation, give `sandbox.failIfUnavailable` the value `true` in `~/.claude/settings.json`:

```json
{"sandbox": {"failIfUnavailable": true}}
```